An audiobook chapter-summary tool stopped at its $1.25 limit, and the developer resent the same figure, hoping to nudge the job back to life. The update came back with status 400.

When a Managed Agents session budget (beta) is changed, the new `max_list_cost` must be strictly greater than the session's consumed list cost, which is its usage priced at public list rates. An equal or lower value is rejected with `budget.max_list_cost must be greater than the session's consumed list cost`. Consumed cost usually lands a fraction past the old cap, so the developer reads `usage.list_cost` and picks a value at least a cent higher, because that reported figure is rounded. This Python update sets $5:

```python
updated_session = client.beta.sessions.update(
    session.id,
    budget={
        "type": "limit",
        "max_list_cost": {"amount": "500", "currency": "USD"},
    },
)
```

An accepted update automatically resumes the work that the budget paused.